**Four mistaken beliefs about streaming from Claude with the Python SDK**

**"No `thinking` parameter means no thinking."** That is false for Opus 5+ and Sonnet 5+. When a Claude API request to one of these models, such as `claude-opus-5-6`, omits `thinking`, the setting it gets is adaptive thinking. Writing `thinking={"type": "adaptive"}` explicitly produces the same mode.

**"Empty thinking text means something is broken."** It is the default on many models. The `thinking` parameter has a `display` field, and its default is omitted on Fable 5/5.1/5.2, Mythos 5/5.1/5.2, Opus 4.7+ and Sonnet 5+. The result is thinking text with nothing in it. A program that wants to show reasoning has to opt in:

```python
thinking={"type": "adaptive", "display": "summarized"}
```

**"Any streaming call lets me fetch the finished message."** Only one of the two forms in the Anthropic Python SDK does. `client.messages.stream()` exposes `get_final_message()`, along with `text_stream` for the text as it arrives. `client.messages.create(..., stream=True)` hands back a raw event iterator and assembles no final message for you.

**"Going async means redesigning the request."** The arguments `model`, `max_tokens` and `messages` are unchanged. What differs is the client object and two keywords: call `messages.stream()` on an async client, enter it with `async with`, and read the text with `async for`.

```python
async with async_client.messages.stream(
    model="claude-opus-5-6",
    max_tokens=64000,
    messages=[{"role": "user", "content": "Suggest a hiking checklist"}]
) as stream:
    async for text in stream.text_stream:
        print(text, end="", flush=True)
```